`eager_input_streaming: true` is a setting on a user-defined Claude API tool that turns off tool-input buffering for that tool in streamed requests. By default the API holds each input parameter until it is fully generated and validated. With the setting on, fragments of the input stream as they are generated, the first fragment arrives immediately, and the fragments are longer.

```json
"eager_input_streaming": true
```